**Worked example: answering a teammate's questions about Claude Haiku 4.5**

A developer joins a team whose product runs on Claude Haiku 4.5 through Amazon Bedrock's InvokeModel API. On the first day she sends four questions, and a senior engineer answers each one.

*"Is InvokeModel a supported way to reach this model?"* Yes. InvokeModel and Converse are the APIs of the `bedrock-runtime` endpoint, and Claude Haiku 4.5 is offered on that endpoint in addition to the main Amazon Bedrock offering.

*"Our config says `global.anthropic.claude-haiku-4-5-20251001-v1:0`, but I remember `claude-haiku-4-5-20251001`. Is ours a typo?"* It's correct. The ID she remembers is the Claude API one. Calls to `bedrock-runtime` name the model with a Bedrock-style ID, which is the longer string. She may also come across `anthropic.claude-haiku-4-5`, the ID for the main Amazon Bedrock offering.

*"I've chatted with Claude Haiku 4.5 on claude.ai. Can I see the system prompt it uses there?"* She can. The prompt used on claude.ai and the Claude apps is public, and Anthropic posts it in the system prompts release notes within the Claude Platform documentation, at https://platform.claude.com/docs/en/release-notes/system-prompts/overview#claude-haiku-4-5.

*"Where do I read about how the model was tested for safety?"* The engineer points her to the Claude Haiku 4.5 system card. That is Anthropic's document on the model's safety evaluations and on the deployment decisions made for it. He adds that she should keep the two names apart: the system card covers evaluations and deployment, and the system prompt is text the model uses in the Claude apps.